**When the context refills right after compaction**

A large file or a bulky tool output can fill Claude Code's context again immediately after automatic compaction has freed space. If compaction works and the context returns to the limit several times consecutively, auto-compaction stops with an error. The text to recognize is `Autocompact is thrashing: the context refilled to the limit...`. Oversized files and tool output are one possible cause of this Claude Code error, not necessarily the only one.